Before asking Claude about a local PDF, a Python program can find out roughly how many input tokens the file and the question use together. Open the file in binary mode, encode its bytes as a base64 string (token counting rejects `url` and `file` document sources), and build one user message from a `document` block and a `text` block:

```python
import base64
import anthropic

with open("/path/to/manual.pdf", "rb") as pdf_file:
    pdf_base64 = base64.standard_b64encode(pdf_file.read()).decode("utf-8")

content = [
    {
        "type": "document",
        "source": {"type": "base64", "media_type": "application/pdf", "data": pdf_base64},
    },
    {"type": "text", "text": "List the main topics of this manual."},
]

client = anthropic.Anthropic()
response = client.messages.count_tokens(
    model="claude-opus-5-6",
    messages=[{"role": "user", "content": content}],
)
print(response.json())
```

The method doing the measuring is `client.messages.count_tokens` from the Anthropic Python SDK.